The prefix check is what a thinking block has failed when a Claude API on-demand compaction request (beta `compact-2026-09-04`) gets a 400 saying that block is `bound to a different conversation`. This happens on models with preserved thinking; handle the error in code, then compact. Two more 400s come from request shape. More than one `compaction` block in a request is rejected, so send only the newest. A last `assistant` turn ending in a tool call without a result is rejected as well, so send that turn's tool results before compacting.